# Troubleshooting: a Claude Code plugin eval shows `Δ` near zero

**Applies to:** `claude plugin eval`, Claude Code v2.1.269 or later.

**Symptom.** The summary table shows almost the same score under `WITH` (plugin loaded) and `W/OUT` (no plugin), so their difference, `Δ`, is close to zero. The case's `tool_used: Skill` grader is failing. This is the most common first finding.

**What the grader measures.** A grader is a pass/fail check applied after a run. This one, often saved as `graders/skill-fired.md`, checks whether your skill produced the answer:

```markdown
---
type: tool_used
tool: Skill
input_match: '"skill"\s*:\s*"(?:[\w-]+:)?your-skill-name"'
---
```

It passes if Claude invoked the skill at least once in the run, and the namespaced `plugin-name:skill-name` form counts too. `your-skill-name` stands for the skill's directory name under `skills/`, the name Claude invokes it by.

**Cause.** Claude isn't choosing your skill when the request is phrased naturally.

**Fix.** Adjust the skill's `description`, run `claude plugin eval .` again from the plugin root, and compare the scores.

**Trying edits with fewer runs.** Every run is a real model call on your account. To test one case with a single arm, once:

```bash
claude plugin eval . --case <case-name> --runs 1 --ablation none
```

Here `<case-name>` is one of the directory names under `evals/`. An arm is one set of runs, either with the plugin or without it. Because only one arm runs, the table prints `SCORE` and `PASS%` and drops `WITH`, `W/OUT`, and `Δ`. One run is noisy, so repeat the test at the default three runs before trusting a description change.